`chat_messages` is the array of messages that the Claude Compliance API's Get chat messages endpoint returns for a Claude Enterprise chat. Each entry has an `id`, a `role` (`user` or `assistant`), `created_at` and a `content` array of blocks. Files and artifacts are listed in `files`, `generated_files` and `artifacts`, and any of these three arrays can be `null`. This entry is shown without them:

```json
{
  "id": "claude_chat_msg_01VnBPkLmtj7YdW5QrXKEA8c",
  "role": "user",
  "created_at": "2026-04-10T08:09:10Z",
  "content": [
    {
      "type": "text",
      "text": "Can you help me draft requirements for our new dashboard feature?"
    }
  ]
}
```